A platform engineer at a logistics firm already keeps her company's Anthropic organization in Terraform and wants her configuration to see which access roles exist, without typing them in by hand. The Anthropic Terraform provider includes a data source for this, named `anthropic_beta_rbac_roles`. It returns the RBAC Roles in `items`, a read-only attribute list, so her configuration can read the roles through it but does not set them there.

```hcl
data "anthropic_beta_rbac_roles" "all" {}
```

The roles are then available as `data.anthropic_beta_rbac_roles.all.items`. The provider is installed by `terraform init` for any configuration that uses `source = "anthropics/anthropic"`, the only official source address. Because the provider is in public beta, she should expect that breaking changes may require updates to her configuration.